Someone browsing a pet adoption app writes, "calm older dog that's fine in an apartment with a cat." The backend gathers forty possible profiles, then orders them with a home-made score that counts shared words. A puppy whose profile says "not calm around a cat" lands on top.

A reranker replaces that scoring step. It takes a query and a list of documents and returns the documents ranked by relevance to the query. Here the adopter's sentence is the query and the forty profiles are the documents.

Voyage AI by MongoDB, the third-party embeddings provider that Anthropic's Claude Platform documentation uses as its example, offers rerankers alongside its embedding models. They are called with `rerank()`. Four are available: `rerank-3`, `rerank-3-lite`, `rerank-2.5`, and `rerank-2.5-lite`, and every one has a 32,000-token context length. `rerank-3` is the one recommended for most applications.